Up to 24 hours is how long a group of Claude requests can take to finish when it is submitted through the Message Batches API, which handles multiple Messages API requests at once. The work itself begins right away, at the moment of creation. Both timing rules describe the Message Batch that results from a `POST /v1/messages/batches` call.